**Own branding or full Zoom features: which Zoom SDK offers which**

Custom UI and a developer's own branding come with a narrower feature set in Zoom's SDK lineup. As the custom video guide of the partner-built Zoom plugin for Claude lays it out, an app that shows its own interface and brand runs video sessions with core video features, and the SDK for that is the Zoom Video SDK. An app that needs the full range of Zoom features and actual Zoom meetings shows Zoom's interface and Zoom's branding, and that is the Zoom Meeting SDK.